The `quote-build` skill in Anthropic's Claude for Manufacturing plugin carries setup hours and run hours separately at every rung of its hours ladder, the ranked list of evidence for a job's hours. A record that gives only a lumped total has an unknown split; the skill says so and never re-amortizes that total across a different quantity. For quantity-break arithmetic it uses the highest rung that does carry a split, and it shows the lumped figure alongside, at the quantity it came from.